A university lab runs a Claude Fable 5.1 agent that edits analysis scripts, and it reads unrelated files one turn at a time. The maintainer prefers to leave beta features off, so the `mid-conversation-system-clear-at-2026-08-21` header is unavailable to her. That header enables turn-scoped system messages, which are system entries that the Claude API clears after a later user message.

The batching nudge has a placement that works without the beta. It goes in a text block in the same user message as the tool results, after the `tool_result` blocks. Each user turn she sends back therefore holds the `tool_result` blocks first and ends with a text block containing this sentence:

```text
First privately list what you need next; then request every item that doesn't depend on another's result in this one response.
```

This still puts the nudge at the end of the current request.